**I'm writing the assertion callback for our self-hosted Claude Managed Agents server. What payload will it receive?**

Under the `oauth_exchange` credential supplier, the server asks your callback for a signed assertion, which it uses to get a short-lived model gateway token. The request is a `POST` with this JSON body:

```json
{
  "version": 1,
  "purpose": "inference",
  "session": {
    "id": "sesn_011CZkZAtmR3yMPDzynEDxu7",
    "agent_id": "agent_011CYm1BLqPXpQRk5khsSXrs",
    "environment_id": "env_01595EKxaaTTGwwY3kyXdtbs"
  },
  "principal": {
    "issuer": "https://login.example.com/oauth2/default",
    "subject": "00u1a2b3c4d5e6f7g8h9"
  },
  "request_id": "req_011CSHoEeqs5C35K2UUqR7Fy"
}
```

The top-level fields are `version`, `purpose`, `session`, `principal`, and `request_id`. The `session` object carries the session, agent, and environment IDs, and `principal` identifies the caller that created the session. Parse leniently: the callback should ignore any field it doesn't recognize.